Transcripts of Claude Managed Agents sessions persist until you delete them, because sessions hold state. The feature that reads those transcripts to reorganize an agent's memory falls outside zero data retention (ZDR), unless the deployment is self-hosted Managed Agents under Legacy ZDR. That feature is Dreams, which the Claude API offers as a research preview.